A record label's counsel wants a music critic's video removed because it plays part of a song. He suspects the critic could argue that the excerpt was lawful commentary.

The `/ip-legal:takedown` skill, in the ip-legal plugin of Anthropic's anthropics/claude-for-legal repository, has a checkpoint for this doubt. In `--send` mode, which drafts a DMCA §512(c)(3) notice, a fair-use gate (*Lenz*) runs as its own step. It is separate from the loud gate on perjury and §512(f), and it comes earlier. If fair use is found "debatable" or "likely", the draft stops and the matter routes to attorney review.

Passing the fair-use gate does not finish the job. In both `--send` and `--counter` modes (the latter drafts a §512(g)(3) counter-notice), the loud gate runs before any final output is written.